A developer at a payroll-software company is writing down how bucket alerts could go silent. Her draft fallback is the email that Anthropic usually sends to admins.

Two cases for customer-owned storage belong on her list, both in organization webhooks (beta, Claude API). When buckets at several organizations, hers among them, begin failing on the same day, she might miss `external_storage.failed`, `external_storage.recovered` and the emails as well. `status.healthy`, the result of the bucket's daily check, is usually `false` in that case.

The second case involves the default workspace's encryption key. If it fails, and it encrypts the endpoint's name, description or signing secret, every event might be missed until the key works again. `status.healthy` remains up to date throughout.

A better fallback is a scheduled `GET /v1/organizations/external_storage/{external_storage_id}`, sent with `anthropic-beta: efs-2026-10-01`, that reads the status directly.